# Field-name comparison: snake_case and camelCase tool results

Tool results in the TypeScript Agent SDK don't share one naming style. `TaskStop` and `NotebookEdit` use snake_case field names, while `Grep` uses camelCase. Writing `taskId` on a `TaskStop` result or `num_files` on a `Grep` result names a field that the type doesn't have.

| Tool | Type | Always present | Optional |
| - | - | - | - |
| `TaskStop` | `TaskStopOutput` | `message`, `task_id`, `task_type` | `command` |
| `NotebookEdit` | `NotebookEditOutput` | `new_source`, `cell_type`, `language`, `edit_mode`, `notebook_path`, `original_file`, `updated_file` | `old_source`, `old_cell_type`, `cell_id`, `error` |
| `Grep` | `GrepOutput` | `numFiles`, `filenames` | `mode`, `content`, `numLines`, `numMatches`, `totalFiles`, `totalLines`, `appliedLimit`, `appliedOffset`, `timedOut`, `stoppedByMessage` |

`TaskStopOutput` is the confirmation returned after a background task has been stopped. Guard `command` before printing it, since it can be missing.

`NotebookEditOutput` reports a notebook edit, with the file's contents from before and after in `original_file` and `updated_file`. A switch over cell types needs two cases for `cell_type` (`"code"`, `"markdown"`) and three for `old_cell_type`, which adds `"raw"`.

`GrepOutput` has many optional fields, and its shape follows `mode`. The mode `"files_with_matches"` produces a list of files, `"content"` produces matched content, and `"count"` produces per-file counts of matching lines.

```typescript
const stopped = (o: TaskStopOutput) => o.task_id;
const edited = (o: NotebookEditOutput) => o.error ?? o.notebook_path;
const found = (o: GrepOutput) => o.numFiles;
```